**Automatic serialization in the MCP Python SDK**

The MCP Python SDK, used to build Model Context Protocol (MCP) servers, automatically serializes whatever a resource function returns. A resource is a read-only data endpoint, and its function only has to return the appropriate Python data structure. Converting data to a JSON string by hand is unnecessary. In this example the function returns an ordinary Python list, even though the resource is labeled as JSON:

```python
@mcp.resource(
    "docs://documents",
    mime_type="application/json"
)
def list_docs() -> list[str]:
    return list(docs.keys())
```